A developer adapting manufacturing workflows for her employer wants to find the place where a quality investigation passes information over to purchasing, so that she can read exactly what crosses between the two departments.

In the Claude for Manufacturing plugin, the `supplier-escape-to-alternate-source` skill points to the contract file `shared/contracts/supplier-caused-flag.md` and describes it as "The only cross-area handoff in the plugin." The skill refers to it by this relative path:

```
../../shared/contracts/supplier-caused-flag.md
```

The supplier-caused flag is raised by `root-cause-capa` when a defect is traced to a supplier. It carries its own `approval_state`, which `supplier-quote-request` checks before acting, along with `is_leading_candidate` and `competing_candidates`. The `determination_made_at` timestamp is also written on it. The plugin is a reference implementation that is not actively maintained.